**Signalling further MCP completions without a count**

Sometimes a Model Context Protocol (MCP) server knows that its reply to `completion/complete` omits some options but cannot say how many exist overall. The 2026-07-28 schema covers this case with an optional true-or-false flag in the `completion` object of `CompleteResult`. The server can leave out the optional `total` count and set that flag, named `hasMore`, to `true`:

```json
{
  "resultType": "complete",
  "completion": {
    "values": ["python", "pytorch", "pyside"],
    "hasMore": true
  }
}
```